**I'd rather talk than type. If I dictate something containing PHI into Claude Code or Cowork, am I stepping outside our BAA?**

Dictation stays inside it, provided your Claude Enterprise organization has the HIPAA configuration applied and you're in local mode. Local mode means a session on your own computer: Claude Code in the terminal, Claude Code in the Code tab of Claude Desktop, or Cowork in Claude Desktop. In those sessions, voice dictation, transcription, voice mode, and read-aloud are all available and all covered under Anthropic's Business Associate Agreement (BAA), so you can use them with protected health information (PHI). They need no Owner action of their own, although Cowork and the Code tab must first be turned on by an Owner.